**Reviewing the Kubernetes rollout of the egress gateway for self-hosted Claude Managed Agents. Does it alter network access to the server pods themselves?**

Yes. The server chart's upgrade for `cma-egress` adds a network policy over the servers' pods, and two ports deserve a check beforehand. Port 9464, used for metrics, gets closed. Port 8400, the API's port, admits every source.

That second change defeats any restriction that you already have on port 8400, because Kubernetes network policies add up: one policy admitting a connection is enough to let it through. To preserve your limit, set this in `cma-server-values.yaml`:

```yaml
egressGateway:
  ownAPIPortPolicy: true
```

Your own policies then have to admit the sources that need port 8400.